Under the HIPAA heading of its data handling terms, the Claude Platform endpoint `/v1/messages/count_tokens` has the status Eligible. This endpoint performs token counting: it takes the structured inputs used to create a message and returns an estimated total of input tokens before the request is sent. A workload that needs HIPAA readiness can therefore use it. Zero data retention is a separate status for the same endpoint, and it is Eligible with restrictions that apply to Covered Models.